A conversation held in Cowork or Claude in Chrome leaves no `anthropic_access` entry in a Compliance API Activity Feed, and neither does one held in Claude for Work or on a claude.ai Enterprise seat. Consumer plans are in the same position, whether Free, Pro, Max or Ultra. All of them are excluded from Access Transparency, the feature that records human views by Anthropic staff of covered Claude Messages API and Claude Code content.